**`Input tag 'fallback'` error on the Claude API**

```text
messages.{i}.content.{j}: Input tag 'fallback' found using 'type' does not match any of the expected tags: {tags}
```

This 400 `invalid_request_error` means two things hold at once: the conversation history includes a `fallback` block, and the request carries no `server-side-fallback` beta. A `fallback` block comes from server-side fallback, the Claude API beta that retries a refused request on another model. Send `server-side-fallback-2026-07-01` with the request to resolve it.